Choosing a different model to give mid-turn guidance changes what that guidance costs in Claude Managed Agents (beta), since the rates applied are those of the model doing the advising. To see the tokens involved, a developer can open the usage of the thread where the consultation ran. The same tokens are counted in the session's totals as well. The model in question is the `model` set in the `advisor` member of the agent's `multiagent` block.